A profile edit in Anthropic's litigation-legal plugin (claude-for-legal repository) can alter how other commands behave. A firm appears in the weekly `/oc-status` sweeps for IP-tagged matters once it is added as standing outside counsel for IP matters. More inbound demands and subpoenas go through `/matter-briefing` and `/oc-status` after the high-risk threshold is tightened. Plaintiff-side questions drop out of `/matter-intake` when side moves from mixed to defense-only; `/demand-draft` keeps working for defense-side pre-suit demands, though its starting frame differs. These are the sample explanations given in the plugin's customize skill.